Claude Opus 4 (`claude-opus-4-20250514`) shared its retirement date, Jun 15, 2026, with Claude Sonnet 4 (`claude-sonnet-4-20250514`). Claude Opus 4.1 (`claude-opus-4-1-20250805`) followed on Aug 5, 2026. These dates are for the Claude API, Claude Platform on AWS, Claude Models on Google Cloud (Anthropic managed) and Microsoft Foundry; Amazon Bedrock and Claude Models on Google Cloud (Google managed) keep separate schedules. For either retired Opus, the suggested model is `claude-opus-5-6`.